**Counting the different connectors a member used in claude.ai**

Calls from organizations with zero data retention never contribute to the per-user count of different claude.ai connectors used, and neither do calls where the connector could not be identified. A Claude Enterprise administrator should keep both exclusions in mind when reading this figure, which `GET /v1/organizations/analytics/users` returns as `distinct_connectors_used_count` inside `chat_metrics`. Over a range set with `starting_date` it is an estimate whose typical error is below 2%, and an aggregated row holds null when the distinct count cannot be computed. The API key must carry `read:analytics`.